# Configuration review: an `external_account` file for Claude Desktop on 3P

**Proposal under review.** A company whose staff sign in with Microsoft Entra ID and have no Google accounts wants Claude Desktop on 3P to use Google Cloud's Agent Platform (formerly Vertex AI). The plan sets `inferenceVertexCredentialsFile` to an `external_account` file, which is a Workforce Identity Federation configuration. The file's `credential_source` is of type `executable`.

**Finding 1: the format is accepted.** `inferenceVertexCredentialsFile` takes any Application Default Credentials JSON format, and `external_account` is one of them.

**Finding 2: the credential source must change.** Claude Desktop does not support `executable` sources. The type has to be `file` or `url`.

**Finding 3: a component is missing.** With an `external_account` file, separate tooling on the device must obtain the token from the identity provider (IdP) and write it to the configured location. Claude Desktop does not perform that step, and the proposal names no such tooling.

**Finding 4: three fields need inspection.** Claude Desktop may refuse the file if `token_url` or `service_account_impersonation_url` is outside Google's own services, or if `universe_domain` isn't `googleapis.com`.

**Recommendation.** For users who have an IdP login and no Google account, in-app Workforce Identity sign-in is the recommended route. It is configured with the `inferenceVertexWorkforce*` keys and has no per-device prerequisite. Staff sign in with their corporate identity inside the app, and the app itself runs PKCE against Entra ID and exchanges the ID token at Google STS. Cloud Audit Logs then shows a workforce-pool principal per user. The other option is to give staff Google identities backed by Entra ID and use in-app Google sign-in.